Problems in the **Continue with Claude** flow (beta) are best found early, since the dialog box can't be restricted to testers after Anthropic enables it. You can rehearse without triggering Anthropic's review of the connector, and you get the dialog box each time, whether the button you click is **Connect** or **Test again**. The place for this rehearsal is the connector's test page on claude.ai.